A hiking-route app wants its agent to check park websites for trail closures. The team's starter config, built for offline jobs, has both web tools switched off.

Looking things up online in Claude Managed Agents takes two changes. First, the needed tool in the agent's prebuilt toolset must be set to `enabled: true`: `web_search` finds pages and `web_fetch` reads a URL. The park addresses are already known, so fetching is enough:

```
{type: agent_toolset_20260401,
 configs: [{name: web_fetch, enabled: true}, {name: web_search, enabled: false}]}
```

Second, if the environment uses `limited` networking, the park sites must appear in its `allowed_hosts`. Enabling the tool alone does not do it: when `allowed_hosts` lists no hosts, `web_fetch` and `web_search` return no page or search result. Listing a site in `allowed_hosts` also opens it to the sandbox.